Amazon Bedrock supports vision (image input) through the Messages API for all Claude models, with one rule about how the image arrives: it must be base64-encoded and embedded in the request body. The two other source types that the Claude API offers, a URL to an image hosted online and a `file_id` returned by the Files API, cannot be used on Bedrock.